An insurance-claims startup has a new hire who searches the Azure portal for a button that connects the company's subscription to Anthropic, and finds none. The starting point is on Anthropic's side, in the Verification Portal, the same place where organizations request Anthropic's programs. There you enter the ID of the AWS account, Google Cloud project, or Azure subscription that you want to make a linked cloud account. An admin of that account runs a short setup inside the cloud, and the portal then checks the result. The link lets the organization's approved programs apply there, but it isn't an approval of any program. If the startup's own customers use Claude through its product on Claude in Microsoft Foundry, it shouldn't link the subscription itself. Its Anthropic account team links the Foundry organization instead.